The Workiom plugin for Claude is made up of two components. The first, also named Workiom, is a connector that connects to mcp.workiom.com. The second, named workiom-vibe-apps, generates vibe apps, the self-contained static web apps that run inside a Workiom tenant. Both components are listed as included on the plugin's page in the Claude marketplace.